# Layering price modifiers on a Claude request

The per-token price of a Claude API request begins with one rate and may then be scaled by multipliers.

**The starting rate.** A request runs at standard prices, at fast mode prices or at Batch API prices. Fast mode charges a premium for up to 2.5x higher output tokens per second. The Batch API processes large volumes of requests asynchronously and halves the price of input and output tokens. These two cannot be combined, since fast mode is not available with the Batch API.

**The caching layer.** Prompt caching reuses previously processed parts of a prompt. Storing content for 5 minutes costs 1.25x the base input price, and storing it for 1 hour costs 2x. One later read is enough for the 5-minute cache to save money, whereas the 1-hour cache needs two. A read has the same duration as the write before it, and its multiplier depends on the model. Caching multipliers stack with the batch discount, and they apply on top of fast mode prices too.

**The geography layer.** For Claude 4.6 and later models, US-only inference requested through the `inference_geo` parameter multiplies every token category by 1.1: input, output, cache writes and cache reads. Claude Haiku 5.5 charges more for prompts over 100,000 tokens, and those higher prices receive the multiplier as well. Fast mode prices are also subject to it.

**Two combinations, per million tokens:**

- Claude Sonnet 5.6 has a batch input price of $1, so a 5-minute cache write in a batch works out to $1 × 1.25 = $1.25.
- Claude Opus 5.5 has a fast mode input price of $8, so a 1-hour cache write with US-only inference works out to $8 × 2 × 1.1 = $17.60.